**Using Claude Code on Vertex AI without personal gcloud credentials**

Someone whose organization runs Claude Code on Vertex AI can sign in without relying on their own gcloud credentials, provided that the organization is also managed in Anthropic's Enterprise Admin Console. The December 8, 2026 release, version 2.1.340, introduced the replacement for those credentials: Google sign-in, which is found in this command:

```
/login
```